**I listed user profiles filtered to restricted and banned, and the first response had zero results. So nobody's flagged?**

Check `next_page` before concluding that. When you list user profiles on Claude Platform, a response can contain no profiles at all, or fewer than the `limit` you asked for, even though the list continues. Page size tells you nothing about whether you've reached the end.

The only stop signal is `next_page` being `null`. If your empty response had a non-null `next_page`, request the following page, and repeat until it comes back `null`. Only after walking every page can you say that no profile matched the `enforcement_status[]=restricted` and `enforcement_status[]=banned` filters.